Outside counsel oversight, litigation prep, regulatory monitoring, privacy impact assessments, M&A diligence, and contract review and redlining were all tasks that legal teams handled with Claude as of May 2026, according to Anthropic. Most teams, the company said, relied on more than one Claude product for them. The account appears in Anthropic's May 15, 2026 article "Deploying Claude across the legal industry."